Every on/off mix of eight speed changes would exhaust the testing budget for a car-rental FAQ bot on the Claude API, so its engineer needs a shorter list.

A measured latency search uses three kinds of combination, meaning sets of changes switched on together:

1. Every change off.
2. Every kept change that isn't a trade on. A kept change did its job when measured alone, and a trade is one that costs quality or money.
3. That same set plus one addition at a time: each trade, and each "can't tell" change still in play (results within the noise, with a favorable point estimate).

Changes sized only from logs aren't crossed in. Each combination runs on each configuration carried forward from the model, effort and thinking sweep, and all the results go in one table.